**Four misconceptions about rosters in Claude Managed Agents**

A roster is the list of agents that a coordinator may delegate to in a multiagent session (Claude Managed Agents, beta). These mistakes come up when developers first design one. Code is Python.

**"Three parallel reviews need three agent definitions."** One definition is enough. A rostered agent can be spawned many times, so the coordinator can send the same review brief for a code change to several read-only reviewer threads and receive independent passes.

**"A single general helper should cover every kind of sub-task."** A roster grows in steps: first `{"type": "self"}` alone, then a cheaper worker for reading, then dedicated specialists. The third step applies when sub-tasks call for different skills. Every skill gets an agent with its own model, a narrow `system` prompt and only the tools it needs, listed by ID next to `{"type": "self"}`.

**"The agent list is written once for all kinds of delegation."** In a `multiagent_20261001` config, `subagents` (threads) and `workflows` (workflow runs) are configured separately. Both have `"type": "enabled"`, a `predefined_agents` list and an `inline_agents` setting of their own. A research lead that wants its cheap worker used in both places lists it under both keys.

**"Calling an agent read-only in its prompt is the whole configuration."** The tool config carries the restriction. A read-only research worker starts with everything off and enables file reading, file search and web access by name:

```python
tools=[{
    "type": "agent_toolset_20260401",
    "default_config": {"enabled": False, "permission_policy": {"type": "auto"}},
    "configs": [{"name": n, "enabled": True} for n in ("read", "glob", "grep", "web_fetch", "web_search")],
}]
```